Marcus, who maintains a financial modelling tool, needs one library held at an exact release while another can simply be the newest. He is unsure how to write the version and whether a typo would be caught for him.

The `BetaPackagesParams` object in the Claude platform's beta Environments API specifies the packages available in an environment. Versions follow the semantics of the relevant package manager. For `pip`, a pinned version looks like this:

```
package==1.0.0
```

A package listed without a version installs the latest one, which suits Marcus's second library. Typos are his to catch: the caller is responsible for validating that both the package and the version exist. Marcus checks the name and release number himself before he sends the configuration.